Two groups of engineers are each sketching an optional authentication add-on for the Model Context Protocol (MCP). Amara, who builds an MCP client, worries that the two designs will clash and that her client will have to cope with both approaches.

SEP-2133 (created 2025-01-21, status Final) addresses this worry by organizing MCP extensions, which are optional additions to the specification, into extension repositories. Grouping extensions this way is meant to avoid the failure case in which different extensions in one area work in incompatible ways. It also lets much of the governance work be delegated to the repository maintainers. For instance, minor updates, bug fixes and non-breaking enhancements are managed by those maintainers and need no new SEP.

Amara's compatibility concern belongs with the maintainers of the relevant repository. Since SEP-2133 is a historical record, she should confirm today's rules in the current MCP specification.